**MCP extensions whose behavior holds for a whole protocol revision**

Implementers who need an optional Model Context Protocol (MCP) extension to behave the same way throughout a protocol revision should check its lifecycle stage. At one of the three stages, the extension's protocol can't change until a new core protocol revision comes out. An extension gets there by way of a second Extensions Track SEP, where SEP means one of MCP's numbered proposals. That stage is called Stable.